The Claude Files API is not available on Amazon Bedrock, and it is not available on Google Vertex AI. The feature uploads files so that Messages API requests can reference them by `file_id` in content blocks. An application that reaches Claude through either of those two cloud platforms can't use that upload-and-reference workflow, including the `client.files` calls of the TypeScript SDK.